Live runs of the support-desk eval in anthropics/single-agent-loop-kit spend real tokens. A single pass over its nineteen tasks comes to around a hundred model calls. The cost is uneven across tasks: the expensive ones are the three diagnostics tasks that reach the device log, because that log is 900 lines long.